The Vertex AI User role (`roles/aiplatform.user`) gives an authenticated principal permission to call Claude models on Google Cloud's Agent Platform (formerly Vertex AI) from Claude Desktop on 3P. Grant it on the project's **IAM** page. With a service-account key file, the role goes to the service account. With in-app Google sign-in, it goes to the Google group that contains the users. An organization that uses a narrower custom role must include at least `aiplatform.endpoints.predict` in it.